**Streaming with `fallbacks="default"`. How do I tell who answered?**

Track the model as events arrive. With server-side fallback, the Claude API may hand a refused request to another model in the same call, even mid-stream. Take your starting value from the `message_start` event, then overwrite it at every `content_block_start` whose block type is `fallback`. In the Python SDK, where `stream` is the result of `client.beta.messages.create` with `stream=True`:

```python
model = None
for event in stream:
    if event.type == "message_start":
        model = event.message.model
    elif event.type == "content_block_start":
        block = event.content_block
        if block.type == "fallback":
            model = block.to.model
```

After the loop, `model` names the model that answered, unless the stop reason was `refusal`, in which case none did. Server-side fallback is in beta (header `server-side-fallback-2026-07-01`) on the Claude API and Claude Models on Google Cloud (Anthropic managed).